A knitting-pattern converter imports an HTTP library for two small things: a timeout object and a client with a proxy, both handed to Claude's Python client. Upgrading `anthropic` to 1.x, the developer is about to add an `httpx2` import, since that fork of `httpx` is what 1.x requires for such objects.

The preferred route drops the import altogether. The SDK re-exports what this module needs:

```python
import anthropic

client = anthropic.Anthropic(
    timeout=anthropic.Timeout(60.0, connect=5.0),
    http_client=anthropic.DefaultHttpxClient(proxy="http://proxy.example"),
)
```

Four re-exports serve this purpose: `anthropic.Timeout`, `anthropic.DefaultHttpxClient`, `anthropic.DefaultAsyncHttpxClient` and `anthropic.DefaultAioHttpClient`. None of them changed in 1.x, and all are already based on `httpx2`. The preference applies where they make the import unnecessary. If the converter later passes a custom `HTTPTransport` or a `Limits` object to the SDK, that object has to come from `httpx2`.